`F6` (or `Ctrl+F6`) takes keyboard focus out of a page loaded in a Cowork preview. Getting in uses two other keys: Tab to arrive at the "Preview page" control, and Enter to step into the page. Claude Desktop added this sequence on 2026-07-07, in v1.19367.0, as keyboard access to the preview pane.